A backend engineer debugging an odd reply wants to read the stored history of one conversation. He searches Redis first and wonders where the text is actually written.

In the Claude Agent SDK hosting cookbook, the gateway uses Redis to remember which pod serves which session and which tenant created it. The conversation itself is saved by `server.py`, which persists transcripts to the directory set by `CLAUDE_CONFIG_DIR=/data`. The same directory holds its caller-ID → SDK-ID map.

What backs `/data` matters. In the Kubernetes tier, where every session has its own pod, `/data` is the pod's ephemeral filesystem. The engineer has to look inside the pod that handles the session, and he has to do so while that pod is alive, because `/data` is gone once the pod is reaped.